With a long line at the copier and ten minutes before class, a high school algebra teacher wants to know how many pages a leveled lesson will come to before she asks for one.

The math reference of Anthropic's `k12-lesson-differentiation` skill sets page caps. The teacher's differentiation plan runs to a maximum of 3 pages, and each student worksheet runs to a maximum of 2 pages. The output is one teacher plan and three worksheets, for the below, at and above grade-level tiers.

For the teacher plan, the 3-page cap works out in practice to a budget of about 1,200 rendered words. When the plan runs long, the skill tells Claude to tighten the tier sections and overview first; the sections "Why this works (1)" and "Why this works (2)" are required and cannot be dropped to fit.